**Q: Can a Registry entry reuse what's in my Server Card? And where do install hints go if I want them on the card?**

Yes to the first part. Under SEP-2127 (MCP Server Cards, Final, created 2026-01-21), an MCP Registry entry can either reference or embed the remote information from an MCP Server Card, the static metadata document that describes a remote Model Context Protocol server before a client connects.

As for install hints, the Server Card format covers remote connectivity only and defines no package-installation types. A vendor that needs to attach installation hints directly to a card can put them in namespaced `_meta`, the card's optional area for non-standard metadata. Descriptions of locally installable packages and their runtime configuration are handled by the Registry's own `server.json` format.